**Q: We're starting to plan this year's gala and I'd love to see how earlier ones did. Does Claude's Blackbaud connector cover events, or is it just donors?**

Events are covered too. With the Blackbaud connector, Claude can search the fundraising events in Raiser's Edge NXT by name or by keyword and bring back details such as dates, locations, and funds raised. For your gala, you could ask:

```
Find any events titled 'Annual Gala' and show details including attendance and funds raised.
```

This kind of event research fits planning future events, comparing how events performed, and looking into past activities. Because keyword search is supported, you don't need an event's exact title to find it.